**The context indicator and compaction in the Claude Code VS Code extension**

The context indicator in the Claude Code VS Code extension is a control from which you can compact the conversation. How many clicks that takes depends on the **New Look** setting (`claudeCode.newLook`), which changes the design of the chat panel and the sessions list. With New Look on, click the indicator and then click **Compact**. With New Look off, clicking the indicator is the whole action.